**Q: Self-hosted Claude Managed Agents on Vertex: do I get both web search and web fetch?**

Only search. Once you turn on web tools, availability follows your `inference.provider` value, the setting that names who answers the server's model calls:

| Provider | `web_search` | `web_fetch` |
| --- | --- | --- |
| `anthropic` (Claude API) | Yes | Yes |
| `foundry` | Yes | Yes |
| `vertex` | Yes | No |
| `bedrock` | No | No |
| `gateway`, `anthropic-messages` format | Yes | Yes |
| `gateway`, any other format | No | No |

So `vertex` agents can use `web_search` but run without `web_fetch`, and `bedrock` agents have neither tool. If you route calls through your own model gateway, its `format` setting decides the outcome: both tools require `anthropic-messages`.